To save setup time, a ski-resort developer keeps every credential for Claude's link to the private lift-status service in one folder of the team's shared repository, the connection token next to the key files.

That habit is risky for an MCP tunnel on Claude Platform, the research preview feature that carries Claude's requests to private Model Context Protocol (MCP) servers. The proxy, a routing component in your network, terminates the inner TLS layer that encrypts payloads from Anthropic's back end. Someone who gets hold of the tunnel token **and** one of your TLS private keys could pose as that proxy and read MCP request payloads. The attack described takes both items, and the shared folder gives away both at once.

The developer should handle the token and the private keys as high-value secrets. Securing them is the organization's responsibility, as is notifying Anthropic if a breach is suspected.